**The Zoom RTMS handshake signature**

The signature used by Zoom Realtime Media Streams (RTMS) has the following format, according to the zoom-rtms skill in the partner-built Zoom Plugin:

```
HMAC-SHA256(clientSecret, "clientId,meetingUuid,streamId")
```

The skill says it is required for both the signaling handshake and the media handshake. For Zoom Video SDK, `session_id` takes the place of `meetingUuid`. Webinars do not get their own identifier here: they still use `meeting_uuid`, not `webinar_uuid`.